**Q: Some connector calls succeed, some error out. What status, and what lands in the `/pre-meeting` doc?**

The status is `OK`. In the pre-meeting skill of the Claude for Financial Advisors plugin, a `source-extract` subagent's read of a system comes back `OK` when some of its calls were answered and others returned an error. The fields it filled go into the prep doc as returned and are never marked pending.

A field hit by an error comes back from the read marked "— not available ([connector] returned an error: …)". Claude is told to show that field in the prep doc as "— pending [connector]" with the error quoted. The skill's reasoning is that an error says nothing about what the connector holds.